Four things may behave differently after an `@zoom/rivet` upgrade: how receivers act in Node runtime or Lambda environments, the shape of event payloads for webhook types, type aliases or the signatures of endpoint wrappers, and module or auth behavior, which can drift from one version to another. These are the compatibility risks listed in the Rivet versioning reference of the Zoom plugin, a partner-built Claude plugin in the GitHub repository anthropics/knowledge-work-plugins.